Someone else can end up signed in as an app's user when the app is waiting for a login result and the login finishes on a different device. Consider a command-line tool that starts a Claude login and waits for the outcome: the sign-in has to be completed on the machine running that tool. Desktop and mobile apps that wait in the same way carry the same requirement under Sign in with Claude, the Claude Platform Beta Service.